**Using `SYSTEM_PROMPT_DYNAMIC_BOUNDARY` in TypeScript**

`SYSTEM_PROMPT_DYNAMIC_BOUNDARY` is imported from `@anthropic-ai/claude-agent-sdk` and passed as its own element of the `systemPrompt` array. The TypeScript Claude Agent SDK sends the strings before it as one text block and the strings after it as a second block, each with its own cache breakpoint.

```typescript
import { readFile } from "node:fs/promises";
import { query, SYSTEM_PROMPT_DYNAMIC_BOUNDARY } from "@anthropic-ai/claude-agent-sdk";

const instructions = await readFile("triage-instructions.md", "utf8");
const ticketContext = "Customer plan: Enterprise. Other open tickets from this customer: 3.";

for await (const message of query({
  prompt: "Triage ticket 4821",
  options: {
    systemPrompt: [instructions, SYSTEM_PROMPT_DYNAMIC_BOUNDARY, ticketContext]
  }
})) {
  // ...
}
```

Outside the Claude API and Claude Platform on AWS, or with pre-release capabilities off, this requires Claude Code v2.1.334 or later.